**Our support bot on Claude Sonnet 5.5 quoted an outdated fee without ever searching. Where do I start?**

Look at your own prompt first. In chat and knowledge work, Claude Sonnet 5.5 sometimes replies from what it learned in training, even though a web search would have caught a detail that has since changed. Typical cases are what's allowed, what's required, and what's charged. Research and support products feel this most, because their answers depend on current details.

Scan the prompt for wording that steers the model away from tools, such as "only use tools when strictly necessary" or "minimize tool calls," and delete it. After that, if your product gives the model a search tool, add a system prompt instruction to check specifics that may have changed, even when the model feels confident.